**I connected our authorization server to Claude Tag through Federated agent access. Which audience should it expect in the token exchange, the base URL or the token endpoint?**

That depends on what you entered when connecting the server. If you supplied an issuer identifier, which is an HTTPS URL on the token endpoint's host, the identity token's `aud` claim is that identifier as you entered it, for example `https://auth.example.com`. If you left the issuer identifier empty, `aud` is the token endpoint URL exactly as registered, for example `https://auth.example.com/oauth2/token`.

In both cases the claim is a JSON array with one element, so configure your library's audience option. The audience names only the destination, so check the subject as well to confirm the organization.